Everyone on Aiko's engineering team can use the new Anthropic-issued program except Aiko. She is in the same group as her engineers, the group is attached to the right role, and she is an Admin in the company's Claude Enterprise organization, so she expected to be included automatically.

Her Admin status explains the gap. In Claude Enterprise, a program or grant (what Anthropic issues to an organization after approving it for a verification program) applies to members through a custom role. A member who should get access needs the role type "Custom" on the Members page. Owners and Admins who keep their built-in role are not covered by custom roles, and that describes Aiko. The place to look is the Members page: anyone meant to receive the grant through the custom role, Aiko included, has to be listed there with the role type "Custom."